Every signature check fails in a knitting pattern marketplace's new checker for Anthropic's access records. The developer decodes a signature line and passes the whole result to the crypto library.

The decoded bytes have two parts. In a checkpoint, the signed statement of the Access Transparency transparency log (beta, Compliance API), the first 4 decoded bytes of a signature line identify the key, and only the remaining bytes are verified.

```python
prefix, signature = decoded[:4], decoded[4:]
```

For each required key, the verifier looks for the line that is named for the organization's origin, `axt.anthropic.com/<organization UUID>`, and whose prefix equals that key's `key_hash`. It then verifies `signature` with the same key's `public_key`. If a required key has no such line, or the signature does not verify, a newly fetched checkpoint is rejected. The checkpoint's origin line is compared before any of this.